**Letting the user check a filled PDF form**

The AI-assisted flow in the PDF Viewer plugin's `/pdf-viewer:fill-form` command ends with the user reviewing the result and being asked to confirm or edit. For that review, Claude captures every filled page using the `get_screenshot` action of the `interact` tool and shows the user. The values visible in those screenshots were entered one step earlier, when Claude sent field names and values in this shape:

```
fields: [{name, value}, ...]
```

The `interact` action that receives them is `fill_form`.